Learners who want to test their understanding and get a completion badge while studying Claude on Amazon Bedrock have a Claude Academy course with 8 quizzes in total. That count includes a final assessment quiz at the end, and quiz 5 of 8 is the one on Retrieval Augmented Generation. The quizzes and the badge belong to the course named "Claude with Amazon Bedrock".